A solo developer behind a knitting-pattern store pressed the review button on her login app, saw a pop-up with several questions, and closed the laptop believing she was done.

The submission isn't finished at that point. Publishing a Sign in with Claude (beta) OAuth app takes two clicks on **Submit for review** in the Claude Console: the first on the app's page opens a dialog box, and the second inside that dialog sends the app.

Up to three things can appear in between. **Prove your domain** supplies a TXT record to add to DNS; she clicks **Check**, then **Continue** once it reads **Proven**. **Include your connectors** is for submitting connectors along with the app's review. A checkbox to accept terms may also show, and she selects it if so. After approval, any Claude user can sign in.